**Where should the Zoom tokens for my app's users live, and do they need encrypting?**

For Zoom's User OAuth and Device Flow, the token-lifecycle guide in the partner-built Zoom plugin (anthropics/knowledge-work-plugins) recommends storing tokens per user in a database. It also recommends encrypting them at rest, meaning while they sit in storage, with AES-256 as the minimum. The guide marks plain-text storage as the wrong approach and shows the token being encrypted before the database write:

```javascript
const encrypted = encrypt(access_token, CIPHER_KEY);
await db.query('UPDATE users SET token = ? WHERE id = ?', [encrypted, userId]);
```